The morning after a release, an on-call engineer at a meal-delivery startup has a list of worries. A customer reported a broken order button, a product lead wants to know whether a new feature is being used, and nobody is sure the deploy didn't break something else. He would rather not leave his terminal to chase each one.

The marketplace listing for the LogRocket plugin for Claude Code covers these cases. According to the listing, the plugin lets users investigate user-reported bugs by searching and watching session replays, analyze feature usage patterns, identify regressions after deployments and surface high-impact issues, all without leaving the terminal. For the broken button, he would have Claude search LogRocket for the relevant session replays and watch them; for the release, he would ask about regressions since the deployment.